**Scheduled tasks in Claude Cowork**

A scheduled task runs customized skills on their own in Claude Cowork. The user creates one by asking Claude or by opening Scheduled in the sidebar. For the briefing skill `/start` and the wrap skill `/update`, the request can read:

```
Set up a scheduled task: run /start every weekday at 8:00am and /update every weekday at 6:00pm, both writing to Daily/<today>.md.
```

The example task, named Daily bookends, runs against Calendar, Slack and Gmail and appends both outputs to that day's file in the Daily folder.